A managed connector in Claude Desktop could be blocked by a Conditional Access policy that demands a managed device. The fix released on 2026-08-04 for third-party (3P) deployments routes the connector's sign-in through the Microsoft Entra account broker of the operating system, on Windows and macOS. Where a device has no broker, sign-in continues in the browser. Version 1.25927.0 exposed this as `managedMcpServers[].oauth.authFlow`.